**Troubleshooting: a telemetry destination on Claude Platform stopped receiving spans**

A telemetry destination is registered for an organization and receives the spans of the workspaces in its scope. When the spans stop, the Claude Compliance API's activity feed can show what changed. Filter `GET /v1/compliance/activities` to the telemetry types:

```http
GET /v1/compliance/activities?activity_types[]=platform_telemetry_destination_auto_disabled&activity_types[]=platform_telemetry_destination_updated&activity_types[]=platform_telemetry_destination_workspace_added&activity_types[]=platform_telemetry_destination_workspace_removed&activity_types[]=platform_telemetry_destination_deleted
```

**Nothing arrives from any workspace.** Look for `platform_telemetry_destination_auto_disabled`. It means that deliveries failed and the destination was switched off automatically. No telemetry is sent to it until an administrator enables it again. A `platform_telemetry_destination_deleted` activity means that the destination was deleted. Its original registration was logged as `platform_telemetry_destination_created`.

**One workspace is missing.** Read the workspace activities against the destination's list type. With an "include" list, `platform_telemetry_destination_workspace_removed` is the one that stops the spans. With an "exclude" list, the cause is `platform_telemetry_destination_workspace_added`, because joining an exclude list ends delivery for that workspace. Removal from an exclude list brings the spans back, unless the removal happened because the destination was deleted.

**A setting seems different.** Check `platform_telemetry_destination_updated`, which covers configuration changes, state changes and changes of workspace scope, whether to the type or to the list through an update's `workspace_ids`. It holds previous and current values for four things only: the endpoint URL, the traces URL, the content mode and the workspaces type. The workspaces that an update put on or took off the list also appear as their own added and removed activities.